# Questions and answers: running the Managed Agents Slack analyst bot

These questions concern the Claude Cookbook's Slack data analyst bot, published April 8, 2026. It pairs Bolt for Python with Claude Managed Agents, called through the `client.beta` methods of the Anthropic Python SDK.

**Why does the last notebook cell never finish?**
It runs `SocketModeHandler(app, os.environ["SLACK_APP_TOKEN"]).start()`, which connects to Slack, begins listening and blocks while the bot is active. Stop it with the notebook's interrupt button. `SLACK_APP_TOKEN` is the app-level `xapp-...` token, generated with the `connections:write` scope.

**Does the bot have to stay in a notebook?**
No. Move the code to a `.py` file and deploy it anywhere able to keep a WebSocket connection open for a long time, since Socket Mode delivers Slack events that way.

**What actually sets the agent working after a mention?**
After creating the session, the bot sends the user's question as a `user.message` event, and the agent starts immediately:

```python
client.beta.sessions.events.send(
    session.id,
    events=[{"type": "user.message", "content": [{"type": "text", "text": question}]}],
)
```

**Is a second question in the thread sent differently?**
The same call is made with the existing session's ID, and the bot streams the events once more. The earlier conversation and the container's files persist from turn to turn.

**How can the agent be given another analysis style?**
Replace its system prompt in `data_analyst_agent.ipynb`, the notebook that defines the analyst agent, and run that notebook again. A new agent is created on the re-run, and its ID is saved to `.env`. The bot's setup code reads `ANALYST_ENV_ID`, `ANALYST_AGENT_ID` and `ANALYST_AGENT_VERSION` from there.